**Enable Developer Mode** is the Claude Desktop command that gives access to the app's built-in configuration window, which is hidden by default and is used to connect one machine to Claude for Government. It sits under **Help** > **Troubleshooting**, and on Windows **Help** is inside the application menu (☰) on the sign-in screen. After the prompt is confirmed, the app relaunches with a **Developer** menu added. Running the command again restores that menu if it is absent later.